**Decision guide: which version of an agent should a coordinator spawn?**

In the Anthropic Terraform provider's `anthropic_beta_agent` resource, `multiagent.coordinator.agents` lists the agents that a coordinator may spawn as session threads. Each entry has three optional nested blocks, `advisor`, `agent` and `self`. The version question arises with `agent`, which takes the agent's `id` and an optional `version`.

**Confirm eligibility first.** A referenced agent has to exist, cannot be archived, and cannot have `multiagent` set on itself. The last rule produces a depth limit of 1.

**To follow new versions,** set `version` to the referenced agent's own `version` attribute:

```terraform
{ agent = {
  id      = anthropic_beta_agent.worker.id
  version = anthropic_beta_agent.worker.version
} }
```

**To use one specific version,** write the number. Any value given must be at least 1.

**Before omitting `version`,** consider that omission does not track the latest release. The entry stays at the version that was latest when the agent was added. Deleting a `version` that was previously set keeps the current version. Two changes do move an omitted version to the latest: a change to `id`, and a change to the entry's position in the list. Reordering the list can therefore change which version the coordinator spawns.

**To let the coordinator invoke itself recursively,** use `self`, a block with no attributes and hence no `version` to choose. It comes with a warning about drift: if a `self` entry is replaced with another agent outside Terraform, the plan does not show the change.